Tomasz recently became an Owner of his contract research company's Claude Team organization. A friend at another lab sent him notes on giving a member's skill, a saved pipeline, to everyone. The notes mention separate **Policy**, **Requests**, and **Plugins** pages under **Organization settings** and an option called **Added by default**, and his screen doesn't match them.

His settings have one **Plugins & skills** page. On Team and Enterprise plans with that layout, an Owner uses the page's **Policy**, **Requests**, and **Inventory** tabs. Tomasz checks on **Policy** that **Publishing** is **Open** or **Requires review**, and the member selects **Publish to org**. If review is required, Tomasz approves it on **Requests**. On **Inventory** he finds the published copy, the one not marked **Member**, opens **Default access** from its row's menu, and chooses **Installed by default** or **Required**. A member's plugin follows the same path.